**Q: Just enabled the write tools for Microsoft 365 in Claude. What's a safe way to test them?**

Ask Claude for a low-risk write action. A good prompt is: "Draft an email to myself, but don't send it." Creating a draft exercises a write tool of the Microsoft 365 connector without sending a message, so it confirms that write tools are active.

A search is no use as a test, because read and search tools work the same whether or not write tools are enabled. If the draft fails, check the tool's setting in Organization settings > Connectors. Also confirm that a Microsoft Entra Global Administrator approved the updated permissions, which is required if your tenant consented before write tools or the Teams write tools launched.